The iOS Lifecycle Workflow page in the Video SDK skill of the partner-built Zoom plugin for Claude describes the join step in one line: "Join session with session name/topic and display name." An iOS app therefore supplies the session's name or topic along with a display name. This is step three of the page's operational sequence, coming after the token request and the SDK initialization with delegates attached, and before local media starts.